**Looking for the off switch on reasoning**

A developer building a recipe-scaling app in Go wants short answers about ingredient amounts. He is moving to Claude Sonnet 5.6 on the Claude API and searches for a way to stop the model from reasoning before it replies.

Claude Sonnet 5.6 has no such option. It runs every request with adaptive thinking, the thinking mode named `adaptive` in the API, and thinking can't be disabled.

A request uses adaptive thinking in either of two ways. The first is to omit the `thinking` field, which is spelled `Thinking` in the Go and C# SDKs. The second is to send the setting explicitly:

```text
thinking: {"type": "adaptive"}
```

He leaves `Thinking` out of his Go request. For code that ran with thinking off on Claude Sonnet 5.5, the move is to adaptive thinking at `low` effort, since Claude Sonnet 5.6 otherwise defaults to `medium`.